**Why updating an older Claude Code install doesn't fix PATH**

Updating Claude Code never alters PATH, so an install folder that was missing from your shell's search list stays missing after an update. The way to get the installer to add it is to repeat the install command, choosing the command for your channel or version if you want to stay on it. One exception applies: in certain setups you add Claude Code to PATH yourself. This situation affects installs made when the installer did not touch PATH, meaning before v2.1.361.